**Setting up a territory project in Claude**

A Claude project stores the files you use repeatedly together with standing instructions. Every chat you start inside it uses both, so nothing has to be attached or explained twice. These steps build a territory project, and they work equally for a key account, a product line or renewals.

1. Open Projects and click **New project**.
2. Give it a name, such as Enterprise West FY27.
3. If a **Project coordinator** switch appears, make sure it is off. Otherwise you can't share the project with your team.
4. Click **Create project**.
5. Add files such as your stage definitions, last quarter's territory review and a pilot report.
6. Add instructions, changing the details to match your team:

```
State a fact or figure about an account only if it is in a project file, my email, or the CRM, and put the source and its date beside it. Mark anything else as unconfirmed.
Keep internal numbers such as pipeline coverage, deal size, forecast category, and discount limits out of anything a customer could read. Don’t send or update anything without asking me first.
```

7. Start new chats about the territory inside the project from then on.

Team and Enterprise plans let you share the project, so colleagues work from the same stage definitions. Your chats in the project are not shared along with it. Its files are open to teammates, so keep out any customer file they shouldn't see.